Tomás volunteers for a community choir and is wiring its weekly rehearsal call into the group's website. The call is protected by a passcode, and he is unsure where that code goes in his configuration. For Zoom Meeting SDK apps, the Zoom plugin in Anthropic's knowledge-work-plugins repository gives the answer in its environment-variables reference: the meeting passcode is stored in `ZOOM_MEETING_PASSWORD`.

The variable is marked conditional, so it is not on the always-required list with `ZOOM_SDK_KEY` and `ZOOM_SDK_SECRET`. Its value comes from one of two places: the meeting invite details or the Meetings API. Tomás opens the rehearsal invite, copies the passcode into `ZOOM_MEETING_PASSWORD`, and sets `ZOOM_MEETING_NUMBER`, which names the meeting to join, from the same invite.